An inventor client likes working with his patent agent so much that he asks her to advise on a copyright dispute and a supplier contract too. She is registered before the USPTO but is not a licensed attorney. The cold-start-interview skill of the ip-legal plugin, in Anthropic's claude-for-legal repository, gives users who select the registered patent agent role a warning for this case: doing substantive non-patent IP work means running a UPL (unauthorized practice of law) risk. Its advice is to keep that work tightly scoped to research notes for an attorney, not client advice. The warning accompanies the skill's privilege note, under which outputs outside USPTO practice are marked `CONFIDENTIAL — NOT PRIVILEGED` and flagged for a supervising attorney before anyone relies on them.